**My MCP tool succeeded, but the agent got an error message with a file path instead of the data. Is something broken?**

The result was most likely too large to return inline. The Claude Agent SDK applies the same MCP (Model Context Protocol) output limits as Claude Code. When a successful tool result contains no image content and is larger than 25,000 tokens, Claude Code saves the output to a file. It then replaces the tool result with an error message that names the file path.

The data is still available, and the agent can read it back from that file in portions. The `MAX_MCP_OUTPUT_TOKENS` environment variable changes the token limit, though a separate 50,000-character limit on text results can also send output to a file.